A plain `String` given to `client.files.upload` in the Anthropic Ruby SDK is treated as the file's contents. It is not opened as a path, so passing `"report.pdf"` sends that text to the Claude Files API instead of the PDF on disk. Wrapping the path in `Pathname(...)` uploads the actual file.

```ruby
require "pathname"

client.files.upload(
  file: Anthropic::FilePart.new(Pathname("report.pdf"), content_type: "application/pdf")
)
```

This applies to the non-beta `client.files` interface, which requires SDK 1.64.0 or later.